# How to use the interface changes in Claude Code 2.1.247 and 2.1.248

These steps cover day-to-day controls in a Claude Code session. Each one names the release that introduced it.

1. **Write a multi-line dispatch in the agent view.** Press shift+enter in the dispatch input to insert a newline. Version 2.1.248 made this key match the way the prompt behaves.

2. **Dispatch and attach.** Press ctrl+enter in the same input. That binding also dates from 2.1.248.

3. **Switch to auto mode from a permission prompt.** Version 2.1.247 added a tip on Bash permission prompts that points to auto mode. Choosing "Yes, and switch to auto mode" takes one keystroke.

4. **Read a message from another session.** Version 2.1.247 changed cross-session peer messages to collapse by default into one line, shown as `Message from @<sender>: <first line>`. Press Ctrl+O to expand the full body.

5. **Send a feedback report.** When something goes wrong in a session, Claude can draft a report with the `SendFeedback` tool, added in 2.1.247. Open `/feedback` to review the draft and send it. To turn drafting off, use the `feedbackDrafts` setting.

6. **Show an organization's own tips.** Configure `spinnerTipsOverride`, which in 2.1.247 gained `tipsFile`, `label`, and entries with four fields:

```
{id, text, cooldownSessions, priority}
```

With these additions, an organization can rotate its tips alongside the built-in ones.